Rafael leads a small team whose assistant keeps choosing badly among its tools. A colleague insists that only switching models will help, and Rafael wants evidence on whether rewriting would be worth a day.

A Claude Academy demo on tool use with the Claude Messages API tested this. It was recorded in September 2026 on Claude Sonnet 5 (`claude-sonnet-5`) and followed Meridian, a fictional engineering consultancy. Meridian started with six thin tools, each with a one-line description. It merged four overlapping ones, kept the permit and billing tools, and rewrote its tool definitions, the JSON that describes tools to Claude. The same 30 questions ran on the same model with each set. The six thin tools scored 14/30 (47%), and the three consolidated tools scored 26/30 (87%).

Results may differ on newer models, so Rafael should run his own labeled questions before and after a rewrite.